**Q: Are there AWS-flavored names for things like Skills, effort or beta flags? I'd rather not keep two request builders.**

One builder is enough, because Claude Platform on AWS takes the same parameters as the Claude API for these features.

- **Beta features** use the standard `anthropic-beta` header.
- **Agent Skills**, both pre-built and custom, use `container.skills`. The pre-built PowerPoint, Excel, Word and PDF Skills work without extra setup.
- **Adaptive thinking** and the **effort parameter** work with unchanged parameters.
- **Extended thinking** also works the same way, but only on the models that support it.

The platform does have documented feature limitations, so check those for exceptions. The differences between the two platforms' requests are the base URL, the authentication method and the `anthropic-workspace-id` header.